**Questions and answers: where the numbers come from when budgeting a Claude latency search**

These answers concern a measured latency search on the Claude API, in which many speed changes are weighed on an eval that covers the workload. The baseline is the current setup. A configuration is one combination of model, effort level and thinking setting.

*Nothing has run yet. What can I quote?*
Take token counts from the logs or the code, fetch the current Models Overview and Pricing documentation, and produce a range. Label that range as an estimate.

*When does the estimate get replaced?*
After the baseline run, the baseline's price is its measured cost per request. Re-price again from what each stage cost, and state whether dollars or minutes is the limit that binds.

*How do I price configurations the eval hasn't seen?*
Send each one about twenty requests spread over the task types. This check shows whether the API accepts the configuration, and it is read for acceptance, tokens and seconds only.

*The quick first pass can't fit them all. Do I postpone the models with the highest list price?*
No. List price is never the test. Put off the configurations with the highest measured cost and seconds per task, and keep every model in at its default settings so that none is excluded whole. The pass itself uses a stratified subset of tasks that retains the hardest ones and is large enough for the chosen percentile.

*Can I borrow from the end of the plan to fit more in?*
Cut the plan first. The reserve for the final re-run pays for one fresh full pass over the eval plus two rounds in which each kept change is removed once, and it is set aside before the rest is allocated.